`APIPromise` is the kind of promise that most methods of the Anthropic TypeScript SDK return. It has two methods, `.asResponse()` and `.withResponse()`, that expose the raw `Response` from `fetch()`, which is useful for reading headers. Neither one hands back an error response: if the Claude API answers with an error status, both throw an `APIError`.

```typescript
const client = new Anthropic();

const response = await client.messages
  .create({
    max_tokens: 1024,
    messages: [{ role: "user", content: "Hello, Claude" }],
    model: "claude-opus-5-6"
  })
  .asResponse();
console.log(response.statusText);
```